**Q: I review tool lists before approving integrations. Which Scribe MCP tools deal with documents, and what are their exact names?**

Five of the 11 tools in the Scribe MCP listing on the Claude marketplace have "document" or "documents" in their names:

- `search_documents`
- `list_all_documents`
- `read_document`
- `show_document`
- `update_document_sharing`

Watch the number in each identifier: `search_documents` and `list_all_documents` are plural, while `read_document`, `show_document` and `update_document_sharing` use the singular. Reading and showing a document appear as two separate tools. Scribe MCP connects Claude to Scribe, and its description says that Claude can search guides and documents. It also says that the connection authenticates with OAuth and respects your existing Scribe permissions, so Claude only sees documents visible to you.